Picking a model is the open question for a used-car inspection app, where Claude reasons, looks up a vehicle's service history through a tool, and then fields the buyer's typed follow-ups. The team wants the earlier reasoning to stay part of what is reused cheaply on each call.

That reuse is prompt caching, and the reasoning arrives as thinking blocks. These Claude models keep earlier thinking blocks in context and in the cached prefix by default, even after user content that is not a tool result is added:

* Claude Opus 4.5 and later Opus models
* Claude Sonnet 4.6 and later Sonnet models
* Claude Haiku 5.5
* Every Claude Fable and Claude Mythos model

Any model outside this list removes previous thinking blocks at the buyer's follow-up and invalidates the cache. Claude Opus 4.5 qualifies but is deprecated on the Claude API.